An agent that drafts grant applications for a community theater runs on Managed Agents. It needs attendance figures from the theater's ticketing system, which only the developer's own code can query. She has been waiting for `tool_use` blocks, as in an earlier Messages API project, and can't find the agent's requests.

Managed Agents handles custom tools, meaning tools that the developer defines, through events:

1. Declare the tool on the agent with `type` `"custom"`.
2. Watch for `agent.custom_tool_use` events, which is how calls arrive.
3. For an allowed call, run the ticketing query and reply with a `user.custom_tool_result` event.

The Messages API differs at each step: it takes definitions in the request's `tools`, returns `tool_use` blocks, and receives `tool_result` blocks. Custom tools on Managed Agents are available for all models on the Claude API, Amazon Bedrock, Claude Platform on AWS, and Claude Models on Google Cloud (Anthropic managed).